**How AI clients reach Zoom's tools and data**

Connecting an AI system to outside tools and data sources in a standardized way is the job that the partner-built Zoom plugin for Claude assigns to the Model Context Protocol (MCP). Zoom takes part by hosting MCP surfaces of its own, which a client discovers and then calls using the protocol. This explanation appears in the zoom-mcp skill of the Zoom plugin, found in the GitHub repository anthropics/knowledge-work-plugins.